An old shell snippet for making test certificates has been passed around a greenhouse automation company for years. An engineer connecting claude.ai to the private sensor server isn't sure that its curve, hash, and lifetime suit the job.

For an MCP tunnel in Claude Enterprise with the **Your own CA** option, use this OpenSSL 3 command in bash or zsh. It creates the certificate authority (CA) with an EC secp384r1 key, SHA-384, and 1825 days of validity.

```bash
(umask 077; openssl req -x509 -newkey ec -pkeyopt ec_paramgen_curve:secp384r1 \
  -pkeyopt ec_param_enc:named_curve -nodes -sha384 -days 1825 -keyout ca.key -out ca.crt \
  -config <(printf '%s\n' '[req]' prompt=no distinguished_name=dn x509_extensions=ca \
    '[dn]' 'CN=MCP Tunnel CA' '[ca]' basicConstraints=critical,CA:TRUE,pathlen:0 \
    keyUsage=critical,keyCertSign,cRLSign subjectKeyIdentifier=hash))
```

Run it in a new, empty directory, where it writes `ca.key` and `ca.crt`. Use this CA for the one tunnel, because anyone who can read the namespace's Secrets (Kubernetes) or `data/` (Docker Compose) can read its key.